**`docker compose logs --since 1h mcp-proxy` as a CA replacement check**

This command shows the last hour of logs from `mcp-proxy`, the proxy service of a Claude Enterprise MCP tunnel on Docker Compose:

```bash
docker compose logs --since 1h mcp-proxy
```

While replacing the certificate authority (CA) of a server certificate that you supplied, look for `TLS certificate reloaded` with a time later than your copy of the new files. A host with that line is ready. So is a host whose containers you created again after the copy. Continue only when every host passes one of these two checks.